**Throttling one workspace's Claude API traffic**

*Our dev workspace runs heavy test scripts. What can I throttle for just that workspace, and where in the Console?*

Workspace rate limits cover three measures: requests per minute, input tokens per minute and output tokens per minute. To set them, open the Rate limits page in the Claude Console at `platform.claude.com/spending/rate-limits`. Choose your dev workspace in the **Workspace** dropdown menu, then click **Edit** beside the model you want to restrict.

These settings can keep the workspace below your organization's rate limits, though they can't push the organization's limits any higher. Monthly cost is a separate control, the workspace spend limit, found at `platform.claude.com/spending/spend-limits`.